**I count failures by reading `result.error.type` from every ended workflow run. A colleague says that report will never show us hitting the open-run limit. Is she right?**

She is. In Claude Managed Agents (beta), the error type for the open-run limit on dynamic workflow runs, `max_workflow_runs_error`, appears only on the `workflow_run.error` event. The server sends it when it refuses a start at the limit (10 open runs by default). Since the refused start creates no run, no `workflow_run.status_ended` event follows for it, and so no `result.error` ever holds that type.

To count these refusals, also read `workflow_run.error` events and check `error.type` there. They arrive with `workflow_run_id` set to `null`, so tally them separately from your per-run records.